Adding any outside image source to a sailing club's race-results site means a ticket to the hosting provider and a week's wait. The volunteer developer wants an AI sign-in option on the login page by Saturday and assumes that its logo will need such a ticket.

No ticket is required for displaying it. The Claude button, part of Claude Platform OAuth (a prerelease Beta Service that might not be suitable for production use), is an `<a>` element that contains its logo as an `<svg>`. Showing it therefore needs no Anthropic host in the page's Content Security Policy. The element goes wherever the button should appear:

```html
<a class="claude-button" href="/auth/claude">
  <svg ... aria-hidden="true">...</svg>
  Sign in with Claude
</a>
```

A form-submitting version is a separate case: a `form-action` directive, if present, must then list `https://auth.claude.com`.